**Setting up Claude Managed Agents sandboxes on GKE. What happens if I leave the `gke` DNS and API version settings alone?**

The `cma-sandboxes` chart falls back to defaults. `gke.dns`, which describes how the cluster serves DNS alongside `gke.kubeDnsUpstreamIP`, is `kubeDns` unless you change it. `gke.sandboxAPIVersion`, the Agent Sandbox API version, is `auto` unless you name `v1alpha1` or `v1beta1`.

Check the DNS default against your cluster. One on Cloud DNS for GKE, the Autopilot default, sets `gke.dns: cloudDns`. A Standard cluster on kube-dns that runs NodeLocal DNSCache sets `gke.dns: nodeLocalCache`, which Helm refuses without `gke.kubeDnsUpstreamIP`. Helm also refuses `cloudDns`, `nodeLocalCache` or a named `gke.sandboxAPIVersion` on any platform other than GKE.